**Server-managed settings and Anthropic-hosted cloud sessions**

Server-managed settings are Claude Code policy that an administrator sets centrally, for example in the claude.ai admin console, and that Claude Code fetches instead of finding on a device. They are the only way to set policy for a Claude Code cloud session in an Anthropic-hosted environment. Such a session reads neither the MDM profile nor the `managed-settings.json` file on the developer's device, so rules deployed only through those two mechanisms never reach it.